**`CLAUDE_CODE_DISABLE_ACCOUNT_DIALOG` and the account prompt**

`CLAUDE_CODE_DISABLE_ACCOUNT_DIALOG=1` turns off the "This session belongs to another account" dialog in Claude Code. It arrived in version 2.1.339 (December 7, 2026), together with a "don't ask again" choice in that dialog. The release also added a prompt in the terminal before a conversation continues on a different account or organization than it started on. That prompt offers three options: exit, change login, or continue in a copy.

```
CLAUDE_CODE_DISABLE_ACCOUNT_DIALOG=1
```